From 50 emails a day to hundreds: that is how much one inbox grew, by Anthropic's account of its business development team's work. The team's response was a Claude Cowork workflow in which replies are drafted automatically, written in the tone and format of the representative, and left ready for that person to sign off. This workflow is one that Anthropic presents in its webinar "Claude for Business Development Representatives".